**Worked example: provisioning an MCP Tunnel with the Tunnels API and an in-house CA**

A platform team already runs its own PKI and wants to provision MCP Tunnels (private beta) from its own scripts. The Tunnels API supports such custom workflows. Each request carries the three headers shown below.

The team first creates the tunnel with an empty JSON body:

```shell
curl -X POST https://api.anthropic.com/v1/tunnels \
  -H "Authorization: Bearer $API_TOKEN" \
  -H "anthropic-version: 2023-06-01" \
  -H "anthropic-beta: mcp-tunnels-2026-02-24" \
  -H "Content-Type: application/json" \
  -d '{}'
```

`GET /v1/tunnels` lists tunnels, and `POST /v1/tunnels/{id}/reveal_token` reveals the tunnel token.

Before uploading `ca.crt`, the team checks it. It has to be one PEM-encoded certificate of at most 8 KB, within its validity period, with BasicConstraints `CA:TRUE` marked critical, a SubjectKeyIdentifier extension, and `keyCertSign` in KeyUsage. Then the team registers it:

```shell
curl -X POST "https://api.anthropic.com/v1/tunnels/${TUNNEL_ID}/certificates" \
  -H "Authorization: Bearer $API_TOKEN" \
  -H "anthropic-version: 2023-06-01" \
  -H "anthropic-beta: mcp-tunnels-2026-02-24" \
  -H "Content-Type: application/json" \
  -d "{\"ca_certificate_pem\": $(jq -Rs . < ca.crt)}"
```

A `GET` on the same path lists the tunnel's CA certificates, of which at most two can be active at once.

Last comes the server certificate, which the MCP Gateway presents during the inner TLS handshake and which is not uploaded to Anthropic. The registered CA signs it directly. Its AuthorityKeyIdentifier matches the CA's SubjectKeyIdentifier, it is within its validity period, and its SAN contains `*.<tunnel-domain>` to cover all routes. The team's template adds an ExtendedKeyUsage extension, so it must include `serverAuth`.

Both certificates need RSA 2048-bit or larger, or ECDSA P-256 or larger, with a SHA-256 or stronger signature.